**When a solid-looking prompt fails after deployment**

Real-world inputs are more varied than the few examples a developer tries while drafting, and people use a deployed Claude API application in unforeseen ways. Under those conditions a prompt may fall apart quickly in production, even though it seemed sound beforehand. The earlier good impression came from limited testing, which exposed the prompt to only part of what users would later send.